Authenticating with Google Cloud Platform (GCP) takes a single command, as described in a reference answer from Anthropic's Claude Cookbook guide on retrieval augmented generation, published July 2, 2024. That reference answer was the standard against which the guide's end-to-end evaluation graded a question about GCP authentication. The instruction it gives is to run the following `gcloud` command:

```
gcloud auth application-default login
```